Answering questions, summarizing information and performing actions in Close CRM are the three abilities that Claude gains when it is connected to Close. They are stated in the Claude marketplace, where the Close listing includes them under core functionality. What makes them possible is a Model Context Protocol (MCP) connection called the Close MCP server.